# Decision guide: when should an MCP tool create its task under SEP-2322?

MCP SEP-2322 (Multi Round-Trip Requests, Final, created 2026-02-03) defines two ways for a server to ask a client for input during a request such as a tool call. In the ephemeral workflow the server accumulates no state, and asking for input ends the request. In the persistent workflow the server creates a Task and holds state for it. The SEP is a historical record of the accepted design, so check the current MCP specification before implementing.

**The tool needs input before it can begin, and persistent processing afterward.** Start ephemeral and create the task once the input has arrived. The server then stores nothing until it holds what it needs to start work. The exchange has four steps:

1. The client sends the tool call with task metadata.
2. The server replies with `inputRequests`, which terminates that request.
3. The client sends a new tool call, fully independent of the first, carrying `inputResponses` and the task metadata.
4. The server returns a task ID and processes the request in the background.

**The tool discovers mid-task that it needs more input.** Stay in the Tasks API. After step 4, every later interaction uses it.

**The tool has returned a task and would now prefer to drop its state.** That option does not exist. Returning a task commits the server to storing state for as long as the task lasts, and no transition leads from the persistent workflow back to the ephemeral one.

Since the switch runs in one direction only, the choice to weigh is how early to return the task ID.